Model size does not settle which Claude model consumes more tokens on a coding task. Anthropic's runs over 478 SWE-bench Pro problems include a case where the larger model needed a little over a third of the cache reads (prompt tokens served from the prompt cache) and a little over half the output tokens of the smaller one. The smaller model was Claude Sonnet 5.5 at its default effort, `high`. The larger was Claude Opus 5.5 with effort, the Claude Platform's per-request cost and intelligence setting, set to `low`.